**platform.claude.com in Claude Code**

platform.claude.com became the address for OAuth and API Console URLs in Claude Code 2.1.7. Before that release, Claude Code, Anthropic's agentic coding tool for the terminal, used console.anthropic.com for those URLs. The change covered both kinds of URL, the OAuth ones and the API Console ones.